**Server-side Auto mode checks on the test device**

**Server-side Auto mode checks** is the Claude Desktop setting that has sessions ask the model provider behind an LLM gateway to review Auto mode actions. Testing that review requires a device where the setting is on, which is the default in current versions. If it's off, turn it on for one test device. Pick a device that isn't signed in to an Enterprise Admin Console organization, because the console can't limit the setting to a group. With a profile or a bootstrap server, change only that device's profile or the response for its user.